Someone who wants Claude to look up blockchain data without obtaining an API key or authenticating has a free option in the Claude marketplace. The Pocket Network Foundation supplies it, in the words of the listing, "as a free public good," and the queries pass through Pocket Network's decentralized RPC (remote procedure call) gateway. That plugin is called BlockchainQuery, and it covers 60+ networks.